Scaled experimentation and sub-agent delegation can both be supported by having agents start several dev environments. On Niteshift, a cloud agent platform in the Claude Marketplace, the user sets a goal and has the agents spin up those environments. The feature appears in Niteshift's listing as "Multi Agent Orchestration".